The 10-minute wait in an Enterprise Frontier Safeguards (EFS) setup starts when the first new object arrives under `safeguards-data/slab/` in your organization's folder of the bucket. It applies after you turn on the EFS beta for a workspace on Claude Models on Google Cloud (Anthropic managed). Until the wait ends, the new workspace gets test requests and nothing else, while real traffic stays on your existing workspaces. The method fails if another workspace already sends data to that bucket. In that situation, ask your Anthropic account team before sending real traffic.